The Claude Pro plan can be bought directly inside the Claude app for iOS. A person starts the sign-up from the app's Settings screen, chooses "Get Pro plan," and then follows the payment instructions that appear. The transaction is completed as an in-app purchase, so the steps from opening the app to paying for Claude Pro take place within the iOS app.